# Decision Guide: Consuming a Claude Stream in the TypeScript SDK

After `client.messages.stream()` has been called in the Claude API's TypeScript SDK (`@anthropic-ai/sdk`), the right way to consume the stream depends on what the program does with the reply. A delta, in the table below, is one incremental piece of content.

| The program needs | Use |
| --- | --- |
| Only the new text as it arrives | `stream.on("text", ...)` |
| The whole reply as one object | `stream.finalMessage()` |
| Immediate display in a terminal | `process.stdout.write()` |
| Display in a web page | A small buffer of tokens before each render |
| Streaming plus repeated tool calls | `stream()` and `finalMessage()` inside a tool-use loop |

**Text only.** The `text` event hands the callback just the delta string. That is less work than iterating over events and picking out `content_block_delta` by hand.

**The full object.** Streaming does not cost you the assembled result: `finalMessage()` still yields a complete `Anthropic.Message`.

**Terminal or browser.** In a terminal, `process.stdout.write()` flushes each delta so that it shows up at once. In a web UI, consider collecting a few tokens per render, since rendering every one can cause excessive DOM updates.

**Agents.** An agentic loop that streams, known as the streaming manual loop, pairs `stream()` with `finalMessage()` and wraps them in a tool-use loop.

The choices combine. This command-line program uses the first three rows on one stream:

```typescript
import Anthropic from "@anthropic-ai/sdk";

const client = new Anthropic();

const stream = client.messages.stream({
  model: "claude-opus-5-6",
  max_tokens: 64000,
  messages: [{ role: "user", content: "Explain tides briefly" }],
});

stream.on("text", (delta) => {
  process.stdout.write(delta);
});

const message = await stream.finalMessage();
console.log(`\nTokens used: ${message.usage.output_tokens}`);
```